For recruiters and HR teams, the Darwinbox MCP server brings hiring work in the Darwinbox HR platform into Claude. The plugin's Claude marketplace listing says these users can search candidates, move them through the pipeline, schedule interviews, submit feedback, trigger offers and run onboarding end to end. Claude asks for confirmation before any write action is filed.